**`authToken()` and `apiKey()` return types on Java backends**

`authToken()` on `AnthropicBackend` has the return type `Optional<String>` in Anthropic Java SDK v3 (Claude API version `2026-10-21`), and so does `apiKey()` on that class. Under v2, each gave a plain `String` that was `null` if the backend lacked that kind of credential. `BedrockBackend` changes too: its `apiKey()` and `awsCredentialsProvider()` now return an `Optional`. `apiKey()` on `AwsBackend` and on `BedrockMantleBackend` already worked this way.

```java
// v2
String apiKey = backend.apiKey();
if (apiKey != null) {}

// v3
Optional<String> apiKey = backend.apiKey();
if (apiKey.isPresent()) {}
```